A machine learning engineer works across a laptop and two lab workstations, and he wants peer machines kept isolated in his Claude Code sessions. His university department's managed settings have that option off, and managed values normally override anything he sets.

The key is `isolatePeerMachines`, one of the few where a restrictive value wins from a lower scope:

```json
{ "isolatePeerMachines": true }
```

Claude Code honors this `true` over a managed `false` from three places. `~/.claude/settings.json` applies it to all his projects on that machine, `.claude/settings.local.json` applies it to him in one project, and the flag applies it for a single session:

```bash
claude --settings '{"isolatePeerMachines": true}'
```

The shared project file, `.claude/settings.json`, isn't among the three.